`category` and `explanation` are the fields of `stop_details` that describe a Claude streaming refusal, where a safety classifier stopped a response as it streamed. Either field can be `null`. An app therefore can't count on having an explanation from the API to display and should keep a message of its own ready for users.